**Q: How do I make Claude Desktop reject Claude Console sign-ins to organizations that we don't approve? We run a mix of app versions, including some Linux machines.**

Use two keys in one managed profile. List the IDs of the allowed Claude Console organizations in `forceLoginOrgUUID`, in a JSON array with your Claude organization's ID, and set `enforceConsoleSignInOrgList` to `true`. Claude Desktop 5.11492.0 or later then refuses a sign-in to an unlisted organization.

With mixed versions, update every device first. Versions before 5.11492.0 ignore `enforceConsoleSignInOrgList`, and on Linux they treat it as an error in `managed-settings.json`. Deliver the whole profile as machine policy (`HKLM`) on Windows or as a machine profile on macOS, and tell users what changes before you turn the key on.